A backend developer who maintains the company's LLM gateway notices a session-looking value in the model requests coming from Claude for Word. He writes a join between it and the session attribute in the team's trace data, and the query returns zero rows.

The two identifiers look alike but are different. Model requests from a Claude for M365 chat carry a `session_id` key inside `metadata.user_id`. It holds an ID the add-in keeps for each saved chat. The `session.id` attribute on spans sent to a custom OpenTelemetry collector is a separate value that does not match it, and the add-in does not send `session.id` to the gateway or model provider.

To connect gateway logs with spans, he should match `request_id` from a completed `agent.stream` span to the response's message `id`, which requires the logs to record that `id`.